Finding the leads that have gone quiet, pulling up one lead's full timeline and scheduling a follow-up task are all things a salesperson can request from Claude in ordinary words. The same goes for adding notes, assigning owners, moving pipeline stages, and creating or updating leads with custom fields. These requests work in the Supersei sales CRM through its Claude marketplace connector, Supersei CRM.